**Long prompts make each eval run on the Claude API expensive, and my latency testing budget is small. Where would you start?**

With whatever makes the later runs cheaper. If input tokens dominate the cost of a run, as your long prompts suggest, that means caching, so measure it first.

If the plan still doesn't fit, shrink the slice of tasks that each pass covers. The thing to protect is the side-by-side baseline: your current setup, run over the same tasks and interleaved with the candidate configurations in every pass. It is never dropped to save money, however small the budget. Fewer tasks with the baseline alongside is the accepted trade.